Olena inherited a device profile from a predecessor at a design agency. It holds two entries, `isDxtEnabled` and `isDxtSignatureRequired`, that she cannot match to current names. Her goal is to let designers add extras to Claude Desktop while accepting only signed ones.

Both entries concern desktop extensions, and both were renamed. In the baseline managed configuration of Claude Desktop, listed under v1.3036.0 (2026-04-16), `isDesktopExtensionEnabled` was the boolean that allows desktop extensions, renamed from `isDxtEnabled`. Its companion `isDesktopExtensionSignatureRequired` was the boolean that requires signed extensions, renamed from `isDxtSignatureRequired`.

These are MDM key names for plist or registry deployment. Olena updates the profile to the new names and sets both to `true`: the first permits extensions and the second demands a signature. To disallow extensions altogether, she would set `isDesktopExtensionEnabled` to `false`.